**Workaround when a design beside a chat won't send**

A user of Claude Desktop on third-party (3P) 20.10192.0 or later may find that a design open next to a chat can't be sent to Miro or another supported app. The fix in one case is to go to **Artifacts** in the sidebar, open the same design there, and use **Export** and **Send to** from that view. This case arises when the chat has no advanced file analysis. It is separate from organization-wide blocks, such as an administrator setting `artifactsConnectorsEnabled` to `false`.